To learn whether an operation worked in the full-page Client View of the Zoom Meeting SDK for Web, a web app passes `success` and `error` callbacks along with the call, and to handle events it uses `inMeetingServiceListener()`. According to the Zoom plugin's Client View skill, this callback-based API is reached through one global singleton object, `ZoomMtg`.

```javascript
ZoomMtg.getCurrentUser({
  success: (res) => console.log('Current user:', res.result.currentUser)
});
```